Anthropic's client SDKs are the recommended route for streaming mode on the Claude Messages API, in which `"stream": true` makes the response arrive incrementally as server-sent events (SSE). The Python SDK, for example, offers `client.messages.stream()` and supports both sync and async streams. A direct API integration that skips the SDKs is possible, but its own code must then parse and handle every event, from `message_start` through `message_stop`.